**Ending a service account's membership in a workspace**

An organization administrator who wants a service account out of a particular workspace sends a DELETE request to `/v1/organizations/service_accounts/{service_account_id}/workspaces/{workspace_id}`, filling in the IDs of the service account and the workspace. In the Claude API's beta organization API, this operation is named Remove Workspace From Service Account. It works only with an `org:admin` OAuth access token, not an Admin API key. It cannot end the implicit membership in the default workspace, and archived workspaces answer with HTTP 400.